# Two Prohibitions Compared: Usage Terms of the CoCounsel Legal Connector

The CoCounsel Legal connector brings Thomson Reuters CoCounsel Legal into Claude. The terms on its marketplace listing page, called the Usage Terms, contain two numbered prohibitions on handling Thomson Reuters content.

| | Prohibition (i) | Prohibition (ii) |
|---|---|---|
| Concern | Who receives the content | What the content is used for |
| Forbidden act | Providing the content, or making it available, to another Professional AI Tool | Using the content to train, fine-tune, or improve a model, or as a knowledge base, index, embeddings store, or retrieval or inference source |
| Scope | Third-party applications or services that meet the definition below | Any AI or machine-learning model, and any AI system, including for retrieval-augmented generation |

**The defined term.** A Professional AI Tool is "a third-party application or service whose primary purpose is to perform legal, audit, tax, compliance, or accounting research, analysis, drafting, summarization, automation, or similar tasks using artificial intelligence." Only the first prohibition is worded around this definition. The second speaks of any model or AI system.

**What the two share.** Each applies whether the act is done directly or through any tool, agent, model, or interface, and a model context protocol (MCP) connection is named as one such interface.

**The ownership rule beside them.** Thomson Reuters content accessed through the connector, and any output containing it, remains Thomson Reuters content. It stays subject to the Usage Terms and to the organization's agreement with Thomson Reuters for CoCounsel Legal. Connecting through the connector confers no additional rights, and the permitted use is limited to the organization's ordinary internal business purposes.